**Windsor.ai for Search Ads: An Overview**

Windsor.ai for Search Ads is a plugin in the Claude marketplace for reporting on and managing search advertising from inside Claude. It works with three ad platforms: Google Ads, Microsoft Ads (also called Bing Ads) and Yahoo! JAPAN Ads. Windsor.ai makes the plugin, and the marketplace files it under Marketing and APIs. Its developer tier is "Verified," a label for plugins whose developers have had their identity verified by Anthropic.

According to Windsor.ai's listing, the tools are built specifically for search ads. They include per-platform reports, a search terms report and a wasted spend report. With them an advertiser can locate search terms and ad groups that spend money without converting, compare campaigns, and check Quality Score, impression share and budget pacing.

Reporting and editing have different reach. Reports span all three platforms. The listed changes, such as adding and removing keywords and negative keywords or setting budgets, bids and bidding strategies, are described for Google Ads and Microsoft Ads. A negative keyword is a term for which an ad should not be shown.

The plugin is assembled from four kinds of component:

- **One connector:** Windsor Search Ads, which connects to `mcp.windsor.ai`.
- **Five skills:** `google-ads`, `microsoft-ads`, `search-ads-get-started`, `search-ads-insights` and `search-ads-manage`.
- **Four slash commands:** `/campaign-report`, `/pacing`, `/search-terms` and `/wasted-spend`.
- **One agent:** `search-ads-analyst`.